**Q: I'm defining a log schema for sampling iterations from Claude's beta Messages API. Which fields does an ordinary iteration's usage record carry, and which can be null?**

The record is `BetaMessageIterationUsage`, an entry of `usage.iterations` with `type: "message"`. Its fields are:

- `input_tokens`: input tokens used
- `output_tokens`: output tokens used
- `cache_creation_input_tokens`: input tokens used to create the cache entry, default 0
- `cache_read_input_tokens`: input tokens read from the cache, default 0
- `cache_creation`: a breakdown of cached tokens by TTL (`BetaCacheCreation`), or null
- `model`: a `Model`, or null

All four counts are numbers with a minimum of 0. The two nullable fields are `cache_creation` and `model`, so those columns need to allow null.